**Our catalog translation run through the Claude API has to be done before the store opens, and right now it isn't. What are my options, and what breaks?**

For a job that must finish sooner, you have two levers: run independent tasks concurrently, or pack several items into each request. Concurrency helps until rate limits become the bound, so expect that ceiling. Packing changes what the model reads, since each request now holds several product descriptions rather than one, and that can change the answers. Run the packed version through your eval before trusting it, and time it beside the current one-at-a-time setup in the same run, because latency varies with traffic load and time of day.